**Saving time beyond the chat window**

Time savings from a chat stop when the scientist steps away, because each step needs their direction. Getting past that limit means delegating an entire workflow and then checking whether its output can be trusted. Two things come out of practicing this: a weekly-reporting agent that covers your field, and a tested skill that performs part of your work as you would. Claude Academy teaches it under the heading "Learn to work agentically" in AI Fluency for Scientists (beta).